**Q: We're a B2B company picking an attribution model. I heard the U-shaped one is a sensible compromise for businesses like ours. Does Anthropic's marketing plugin agree?**

It does. The plugin's performance-report skill calls position-based attribution, also known as U-shaped, a reasonable middle ground for most B2B companies. The model gives 40% of the credit for a conversion to the first touch and 40% to the last touch, and splits the remaining 20% among the touches in the middle. It is best for valuing both discovery and conversion. The skill also names its limitation: the weighting is somewhat arbitrary.